**Attaching to a Claude Managed Agents thread partway through its work: how do I get past and live events without losing or repeating any?**

A session thread's stream in Claude Managed Agents (beta) doesn't replay earlier events, so combine it with the event list. Open the stream first, list the thread's events second, then skip each streamed event whose `id` the list returned. In Python:

```python
with client.beta.sessions.threads.events.stream(
    thread.id,
    session_id=session.id,
) as stream:
    seen = set()
    for event in client.beta.sessions.threads.events.list(
        thread.id,
        session_id=session.id,
    ):
        seen.add(event.id)
        print(event.type)
    for event in stream:
        if event.id not in seen:
            print(event.type)
```

An empty list isn't necessarily an error. Right after `session.thread_created`, a workflow run thread's list can be empty, because the server writes the thread's first event after it.